The co-founder of a board game publisher left a browser signed in to claude.ai on a shared convention laptop. The developer checks the servers, finds every key and token untouched, and wonders whether the link from Claude to the print-run tools is at any risk.

It is, if the co-founder is an Owner or Primary Owner in Claude Enterprise. An Owner can create both MCP tunnel credentials, the connect token and the setup token, so their claude.ai session alone is enough to impersonate the tunnel's proxy and read requests, including OAuth tokens.

The response depends on what could be exposed:

| Possibly exposed | Response |
| --- | --- |
| One kind of token | Leak response |
| Both tokens | Compromise response |
| A private key | Compromise response |
| An Owner's account | Compromise response |

The convention laptop calls for the compromise response.